Two lab computers run the same script that asks Claude Code for structured summaries of experiment logs. On one, results arrive in the requested shape. On the older one, the answer is unstructured and no error appears, so the research assistant who maintains the script has been parsing it by hand.

The Claude Code version is the thing to check. Before v2.1.205, an invalid schema passed to `--json-schema` in non-interactive mode produced unstructured output with no error. Those versions also treated any schema that used the `format` keyword, such as `"format": "email"`, as invalid. From v2.1.205, `format` is accepted as an annotation that isn't enforced, and a schema that fails compilation makes `claude` exit with code 1 and print `Error: --json-schema is not a valid JSON Schema` with a diagnostic.